**Q: My `ant beta:worker poll --on-work` script launches a new Python process per job. The item is claimed already. How does that process pick it up without polling again?**

Call `handle_item()` on the worker instead of `run()`. In the Anthropic Python SDK, `handle_item` processes one already-claimed work item from a managed agent's self-hosted environment: it sets up the workdir and skills, runs your tools, and keeps the item alive until the session is done.

```python
await client.beta.environments.work.worker(workdir="/workspace", tools=tools).handle_item()
```

With no arguments, it reads four environment variables that `ant beta:worker poll --on-work` sets: `ANTHROPIC_WORK_ID`, `ANTHROPIC_ENVIRONMENT_ID`, `ANTHROPIC_SESSION_ID` and `ANTHROPIC_ENVIRONMENT_KEY`. The worker is a beta, async-only API, so `client` must be `AsyncAnthropic`, and `tools` is your tool list or function.